Lifting a spend cap for a while and restoring it later is not possible for a Claude Managed Agents session (beta `managed-agents-2026-04-01`). After removal, that session can never carry a budget again. If extra spending is needed and a ceiling still matters, keep the budget and give `max_list_cost` a larger `amount`, for example `"4000"` in cents for $40.00, which must exceed the list cost consumed. The irreversible request is `POST https://api.anthropic.com/v1/sessions/$SESSION_ID` with this body:

```json
{ "budget": null }
```